Channels in Claude Code work with two providers only: a Claude subscription and the Anthropic Console. They are unavailable on Amazon Bedrock, Claude Platform on AWS, Google Cloud (Anthropic managed), Google Cloud (Google managed), and Microsoft Foundry. Channels belong to the CLI capabilities that depend on a server-side capability which not every provider exposes.